Giving up a built-in role such as User or Admin is the cost of letting an Enterprise member administer Code Review, PR Steward, and Claude Approvals, because the final step changes their role to **Custom**. That change happens in **Members**, or in your identity provider if roles are managed there. Two steps come earlier. Create a role in Organization settings > Roles, keep only the **Capabilities** the member needs for their own work, choose **Can manage** for **Claude Ship Admin** under **Admin permissions**, and save it. Then add a group in **Groups** containing the role and the member. The result is a Claude Ship admin.